Keeping conversation history, prompts and completions on a server conflicts with Zero Data Retention (ZDR), and server-side storage of that session data is what Claude Code cloud sessions depend on. For that reason a ZDR organization on Claude for Enterprise cannot use cloud sessions, even when a member tries to start one from the Desktop app. A second feature goes with them: Chat and Cowork unified, which relies on cloud sessions, is also turned off under ZDR.